**Q: I declined an RFQ last week. I'm expecting it won't come back up as "waiting on the customer" when claude-for-manufacturing runs a stale check. Is that right?**

That is right. The intake form contract in Anthropic's claude-for-manufacturing plugin states that a decision is never made stale. A stale check looks for inquiries that have gone quiet while waiting on the customer, and every such check skips an inquiry whose `bid_decision_state`, the record of an estimator's ruling, is `declined`. The contract's reason is that the inquiry has already been ruled on, and surfacing it as waiting on the customer would put decided work back in the unbid book.